**The `standup` command in the Slack plugin**

The GitHub repository anthropics/knowledge-work-plugins includes a partner-built Slack plugin, which connects Slack with Cursor IDE and Claude Code so that an agent can work directly with a Slack workspace. One of its commands, defined in `partner-built/slack/commands/standup.md`, is called `standup`. The file describes its purpose in one line: "Generate a standup update based on your recent Slack activity". The command file is a numbered list of instructions for Claude to follow, from identifying the user to handing back a draft.

Identification comes first. Claude is told to call the tool `slack_read_user_profile` without passing a `user_id`. Called that way, the tool returns the profile information of the current user, including that person's user ID and display name.

The user ID feeds the next instruction. Claude searches with `slack_search_public`, using the filter `from:<@USER_ID>` to find the user's own messages and setting `after:` to yesterday's date. According to the command file, this date setting captures messages from the last working day.

After Claude has reviewed those messages and written them up, the procedure ends with the person it was written for. The last instruction is to present the standup to the user for review. At that point the user has three options: edit the text, adjust it, or ask Claude to post it to a specific Slack channel.